A customer-support widget for a bike shop adjusts request options depending on how hard each question looks, switching `thinking` settings and beta headers from one turn to the next. Cache diagnostics on the Claude API, which compares consecutive requests to explain prompt cache misses, keeps returning a `cache_miss_reason` of type `unavailable`. That type means no comparison was produced.

The remedy is to keep the prompt-affecting request parameters constant for the whole life of a cached conversation. The widget should choose these once, when the chat opens:

- `tool_choice`
- `thinking`
- `context_management`
- `output_config`
- `output_format`
- the set of active `anthropic-beta` headers

A difference in any of them can lead to `unavailable` even when `model`, `system` and `tools` match. If the result persists with all of them held steady, the developer falls back on the manual troubleshooting checks for prompt caching.